Sam administers a build server that he reaches only over SSH. An MCP server configured there in Claude Code needs authentication, and he would rather not start an interactive session and dig through a menu just to sign in.

Two CLI commands from Claude Code 2.1.186 (June 22, 2026) do this from the shell. `claude mcp login <name>` and `claude mcp logout <name>` handle MCP server authentication without opening the interactive `/mcp` menu. The release included `--no-browser` stdin redirect support for completing the login over SSH.

For a server he named `tracker`, Sam runs:

```bash
claude mcp login tracker --no-browser
```

When he wants to sign out of that server later, the matching command is:

```bash
claude mcp logout tracker
```